**WebFetch domain safety check in Claude Code**

The WebFetch domain safety check is a step that Claude Code's WebFetch tool performs before it fetches a URL. The tool sends the requested hostname to `api.anthropic.com`, where it is checked against a safety blocklist that Anthropic maintains. The hostname is the only thing sent. The full URL, the path and the contents of the page are not included. The check is on by default with every model provider.